Nadia inherited a config file from a colleague who left the travel agency. It holds four long identifiers with no labels, and she has to work out which one goes in which field before she can recreate the daily agent job.

The prefixes sort them. IDs in the sample Create Deployment call for Claude Managed Agents (beta), `POST /v1/deployments`, begin with a marker of their kind:

- `depl_011CZkZcDH3vPqd7xnEfwTai` is a deployment, returned as the response's `id`.
- `agent_011CZkYpogX7uDKUyvBTophP` is an agent, used in `agent`.
- `env_011CZkZ9X2dpNyB7HsEFoRfW` is an environment, the container configuration named in `environment_id`.
- `vlt_011CZkZDLs7fYzm1hXNPeRjv` is a vault, listed in `vault_ids`; vaults supply stored credentials to sessions.

Nadia puts her `agent_` value and `env_` value into the request body. Her `depl_` value identifies the old deployment, and her `vlt_` value names a vault.